**Does counting tokens use up a resumption token?**

It doesn't. A developer holding the token for a paused Claude turn can request a count and afterward send that same token to resume. The reported figure covers the block that was left unfinished at the pause as well. This works because the Claude API's token counting endpoint accepts the `resumption` field of Resumable Messages, a feature in beta under the `resumption-2026-10-08` header.